Shift+Tab is the key combination that switches permission modes in the Claude Code CLI (command-line interface). The desktop app offers a mode dropdown for the same purpose. One of the modes a user can switch into or out of is auto mode, which routes each tool call through a classifier instead of showing permission prompts. Anthropic gave both methods in its August 7, 2026 article on making auto mode the default in Claude Code.